**Getting the `nextflow` command onto a machine**

To make `nextflow` callable from the shell, the binary has to be downloaded and placed in a folder that is on the path. Running `curl -s https://get.nextflow.io | bash` produces the binary, `mv nextflow ~/bin/` puts it in the user's `bin` folder, and `export PATH="$HOME/bin:$PATH"` lets the shell find it there. This sequence is the quick install given in the installation guide of the nextflow-development skill, in Anthropic's bio-research plugin (GitHub repository anthropics/knowledge-work-plugins).